A report-building tool that takes three minutes may be called twice for one request when its MCP server sits behind a Claude Enterprise MCP tunnel. The reason is that the tunnel client, the pod or host running the tunnel stack, closes its connections routinely at any time of day, and a call caught mid-flight can fail. Claude or the member then has to repeat it. Three minutes fits within the 240-second call length limit, but the longer a call runs, the greater its exposure, so such a tool must tolerate repeated calls.